An engineer at a small newsroom is building a bot that answers reporters in Slack, and he worries that retried notifications will produce double replies or, worse, none at all. The setup guide for the Slack × Claude Managed Agents bridge in Anthropic's claude-quickstarts repository treats event ids as idempotency keys, meaning values used to recognise a repeat.

Anthropic retries a failed webhook delivery with the same top-level `event.id`. Slack retries with the same `event_id`, found inside the body. The bridge should deduplicate on both.

Timing matters on the Anthropic side. An Anthropic id should be marked handled only after handling has finished. If he marked it on arrival and the handler then threw, the retry would be discarded as a duplicate and the reply would be lost. A delivery whose handling threw must be processed again when it returns.